A compaction window in Claude Code is a token boundary that can sit below the model's real context window; the 200K boundary on 1M-context models is one example. When this is the limit a conversation has crossed, `/context` uses different wording from its `Context exceeds` warning:

```text
Context is 94k tokens past the 200k-token compaction window — run /compact to reduce usage.
```

Because the boundary may be lower than the model's context window, requests beyond it can still succeed.